Web fetch is a server tool on Claude Platform. The Claude API fetches the webpage or PDF during the request and inserts the results into the conversation. The developer runs nothing for it and returns no `tool_result`. Timing differs in one case: a fetch called in parallel with a client tool waits until the client `tool_result` blocks are sent back.